The `/usage` command in Claude Code confirms whether the `modelPricing` managed setting, which applies an organization's contracted rates to reported costs, has loaded. Run it in a session that has received the managed settings:

```text
/usage
```

Then look at the Session block. When the setting is in effect, the `Estimated cost` line there shows the note `at your organization's configured rates`. The `modelPricing` setting needs Claude Code v2.1.242 or later.